Flattening a manual into a rule list is the step where task decomposition gives up accuracy, according to the Claude Cookbook's "Cost Optimization on the Claude API" (August 9, 2026). Task decomposition splits an agent's work among the cheapest capable models, and in the guide's claims example the Sonnet decider reads condensed rules in place of the underwriting manual. One missing exception produced a wrong denial. Restoring that clause would pass the ten-claim eval, but the manual holds dozens of similar carve-outs, so a later claim would run into the next one that was left out.